# One Batch, Start to Finish: A Narrated Walkthrough of the Message Batches API

Follow a single job through Claude's Message Batches API, the asynchronous way to run many Messages requests together. A publisher wants a short synopsis for each of 8,000 book chapters.

**Monday morning, submission.** The publisher sends the 8,000 Messages requests, and the system creates a new Message Batch from them. No synopses come back at this point.

**During processing.** The batch runs asynchronously, and every request is handled independently of the others. The publisher's script polls for the batch's status while it waits.

**When results open up.** Access begins at whichever moment arrives first: all messages have completed, or 24 hours have gone by. Most batches complete within 1 hour, but current demand and the publisher's own request volume can slow processing, and in that case more requests might expire after 24 hours. A batch whose processing is not complete at 24 hours expires.

**Monday afternoon, retrieval.** Processing has ended for all requests, so the script retrieves the results. An editor's tool, running its requests in the same Workspace in the Claude Console, can view this batch and its results as well. Batches are scoped to a Workspace, and a request can view all batches created in the Workspace where it runs.

**A month later.** Someone looks for the synopses again. The batch can still be viewed, but the download is gone: results are available for 29 days, and that period is counted from Monday morning's creation, not from the moment processing ended. The copy the script saved is the one to use.